**Guarding a prompt has a cost**

Ingrid built a pub-quiz game on Claude, with the answers written into the prompt. After a player coaxed them out, she piled on defensive instructions, and she now wonders whether she overdid it.

What happened is a prompt leak: content from the prompt was exposed to the user. The Claude Cookbook's Retrieval Augmented Generation guide (July 2, 2024) names two factors to weigh when deciding whether to protect against leaks. One is the risk itself, meaning the potential for sensitive information to get out. The other is the impact on model performance, because protective measures add complexity. The goal is to balance the two. Ingrid should ask how much harm a revealed quiz answer does, set that against what the added complexity costs her game's performance, and keep only the protection that the risk justifies.